Binding guidance, a request for more information, or a referral further up are the three possible responses when a Model Context Protocol (MCP) dispute reaches the authority it was escalated to. To get there, the person raising it writes down what is being decided, which options were weighed and where people disagree, and brings that record along with a clear ask. This sequence is the escalation process defined in SEP-2148, the MCP Contributor Ladder created on 2026-01-15.